A regional sales manager keeps her customer records in one browser tab and her conversation with Claude in another, and she is tired of copying account details back and forth. She wants to ask about customers and change records from the same place.

The item listing in the Claude marketplace on claude.com addresses this. Its tagline reads "Search, analyze, and act on CRM data." CRM stands for customer relationship management, the system where a business tracks its customers. According to the listing, a user can browse, summarize, update, and analyze customer data directly from Claude. The manager would add item with the "Add to Claude" button on its marketplace page, which opens in a new tab, and then make those requests inside Claude.